**Six skills for in-house legal work**

Six skills cover contract analysis, NDA screening, privacy compliance, templated replies, risk assessment and meeting preparation for in-house legal teams. Taken in that order, their identifiers are `contract-review`, `nda-triage`, `compliance`, `canned-responses`, `legal-risk-assessment` and `meeting-briefing`. Together they make up the skill set of the Legal Productivity Plugin, which Anthropic designed primarily for Cowork, its agentic desktop application, and which also works in Claude Code.